A user's conversations and Claude's own memory are never passed along, according to the listing of one memory plugin in the Claude marketplace. By that account, the service gets just three kinds of data, all sent by the plugin's actions: facts that Claude is asked to save, the search words Claude uses, and memories that Claude is asked to delete. The service is Configure, and the listing making this claim is for Configure Memory.